The operations director of a Medicaid managed care plan has two worries before adopting a claims-screening tool. He doesn't want his team rebuilding the data setup every month, and he doesn't want a language model deciding which claims get flagged.

The LOAD-CLAIMS procedure in the fraud-detection skill of anthropics/healthcare speaks to both. It is a one-time onboarding per payer. Claude authors a re-runnable ingest, which is a converter that moves the payer's claims into the skill's schema. Claude validates it and hands back the path to a `.duckdb` database file, and the detection sweep reads that file. The guide states the division of labor directly: "The LLM does the mapping; detection stays deterministic." The model's role during onboarding is to match the plan's data to the schema, and the ingest it writes can be run again later.